Dictation in Claude for iOS and Android, which turns spoken prompts into text, requires a one-time choice on first use. After tapping the microphone icon for the first time, the user needs to select a preferred language. That selection is not permanent and can be changed later in Settings. Languages other than English are supported in beta.